**Individually connected tools in Claude and their search scope**

Individually connected tools, such as a calendar or an email account that a user links to Claude one by one, have a defined search scope. Claude searches what that user's own account can access in those tools and nothing beyond it. A weekly plan built from a personally connected Outlook calendar and inbox therefore draws on the meetings and messages available to that account.